Structured outputs in the Anthropic Python SDK take five steps for invoice extraction: import Pydantic's `BaseModel`, define an `Invoice` class, create the client, call `client.messages.parse()` with `output_format=Invoice`, and print `response.parsed_output`. The feature makes the response from `claude-opus-5-6` follow the schema that the class describes.

```python
import anthropic
from pydantic import BaseModel

class Invoice(BaseModel):
    invoice_number: str
    customer_name: str
    total_amount: float

client = anthropic.Anthropic()
invoice_text = "Invoice #12345\nCustomer: Acme Corp\nTotal: $500.00"

response = client.messages.parse(
    model="claude-opus-5-6",
    max_tokens=4096,
    output_format=Invoice,
    messages=[
        {"role": "user", "content": f"Extract invoice data from: {invoice_text}"}
    ],
)

print(response.parsed_output)
```